Carta Healthcare uses Claude to reduce clinical data processing time by 66% while achieving 99% accuracy, according to a case study summary on Anthropic's healthcare solutions page. Andrew Crowder, VP of Engineering at Carta Healthcare, says on that page that the company's implementation of Anthropic models via Amazon Bedrock has allowed rapid and secure deployment of the newest models for its clinical data abstraction work.